**Loop or cursors? Traversing one agent's sessions in Python**

Visiting an agent's sessions in one direction needs no cursor handling with the Python SDK for Claude Managed Agents (beta), since the returned page can be iterated directly:

```python
first_page = client.beta.sessions.list(limit=1, agent_id=agent.id)
for listed_session in first_page:
    print(f"{listed_session.id}: {listed_session.status}")
```

Moving both ways calls for explicit cursors. `page=first_page.next_page` advances, `page=second_page.prev_page` returns from the second page, and `.data` holds the sessions of the page in hand. A cursor equal to `None` signals an end of the list.